**What should change between request 4 and request 5?**

Only the newly appended turns should differ. Everything else that an agent harness sent to the Claude API in request 4 should appear identically in request 5. This matters for Claude Fable 5.1 because a thinking block passes the prefix check only while the content ahead of it is unchanged. A vanished reminder or a shortened old message would show up as a mismatch. Recording the exact outgoing requests for several ordinary turns and comparing consecutive pairs is one method of auditing a harness for history edits.